**My code only ever appends messages, yet I'm failing prefix checks on Claude Sonnet 5.6. We do go through a company gateway. Related?**

It may well be. The prefix check on Claude models with preserved thinking, Claude Sonnet 5.6 included, requires that `system`, `tools`, and earlier messages stay as they were when each thinking block was produced. Append-only code is exempt from changes only when nothing rewrites its requests in transit. A gateway, a proxy, or a library that alters the request can introduce a change your own code never made. To find out, capture the request your code builds and the request that the gateway actually sends, and compare the two for differences in the system prompt, tools, messages, and thinking blocks.